# Troubleshooting: Claude Tag setup stalls, or a connected tool returns nothing

Claude Tag is Claude working in a team's Slack channels. It is available on Team and Enterprise plans on Anthropic's first-party service, and an Owner of the Claude organization runs setup at `claude.ai/admin-settings/claude-tag`.

**Symptom: setup displays a message where the next step should be.**
Look the message up under Setup errors on the Claude Tag troubleshooting page. That list covers every message setup can show instead of the next step, and each one is paired with its fix. If you left setup after pairing a workspace, **Resume setup** continues from the next step.

**Symptom: Claude replies, but a tool you connected doesn't come back with data.**
Start a new thread and ask what the channel can reach:

```text
@Claude what can you access from this channel?
```

- If the tool is missing from the list, open the **Claude's connectors** tab under **Claude's access**. Connect the tool again if it is absent there, or open its page and check that it applies to this channel.
- If Claude says "I can't reach…" in a thread that began before you connected the tool, Claude wasn't told about the new connector. A fresh thread fixes this.
- It is also worth comparing the service against Claude Tag's network requirements, which state what your organization's services must allowlist so that Claude can reach them.

**Symptom: you can't find the request in the tool's audit log.**
Search under Claude's account. Claude Tag uses agent identity, which means Claude has accounts of its own in the services it connects to, and this affects both audit logs and access. The check for a tool connected with Claude's own account passes when data comes back and the request appears in that tool's audit log under Claude's account.